If a bill shows cached input charged at four times the Claude Fable 5.1 rate while ordinary tokens cost the same, the application is probably on the earlier release. Its cache reads are $1/MTok, compared with $0.25. The IDs to look for are `claude-fable-5` (Claude Fable 5) and `claude-mythos-5` (Claude Mythos 5). They still work and match Claude Fable 5.1 in tier and limits, though new work is better placed on `claude-fable-5-2`.